Generating the charts for an earnings update calls for Python and three libraries: matplotlib, pandas and seaborn. Creating the report document calls for the DOCX skill. Both are mandatory, while the XLS skill, which handles model updates, can be left out because earnings updates do not require it. These are the dependencies of earnings-analysis, a skill in the anthropics/financial-services GitHub repository.